Two ways of authenticating to Amazon Bedrock came to the Anthropic CLI (`ant`) in version 2.15.0, dated 2026-12-01. Requests were signed with whatever credentials the AWS default credential chain located, unless `AWS_BEARER_TOKEN_BEDROCK` held a value, in which case that value was sent as a bearer token and no signing took place. Either way, the setting that routed requests to a Bedrock region was the environment variable `ANTHROPIC_BEDROCK_REGION` or the flag `--bedrock-region`.

```sh
# Bearer token instead of signed requests
export ANTHROPIC_BEDROCK_REGION=<region>
export AWS_BEARER_TOKEN_BEDROCK=<token>
```